A "respond directly" instruction is not a dependable off switch for thinking on Claude Fable 5.2. Anthropic tested a prompt that told the model to answer without deliberating, and at `medium` effort and above the model kept thinking anyway. Effort is the setting that determines how much the model thinks and how many tokens it uses. When basic requests are slow or costly, use a lower effort level for those turns instead of relying on prompt wording.